**`/sandbox` on Linux in Claude Code 2.1.310**

The `/sandbox` command and the sandbox startup warning were improved for Linux in Claude Code 2.1.310. When Ubuntu's AppArmor restriction on user namespaces keeps bubblewrap from starting the sandbox, both now name that restriction and say how to lift it. The change applies to the case where this particular restriction is what blocks bubblewrap.

```
/sandbox
```